Neither AWS route, meaning Amazon Bedrock or Claude Platform on AWS, nor Azure-hosted Microsoft Foundry lists one model family for the compaction and preserved thinking beta, which can keep thinking valid in turns after a compaction summary. For that family the beta is available only through Anthropic-hosted Microsoft Foundry, Claude Models on Google Cloud (Google managed) or the Claude API. The family is Mythos, in both versions: Claude Mythos 5.2 and Claude Mythos 5.1.